**Making a code-review persona available in all your projects**

To have Claude Code check submissions for bugs and security issues, evaluate performance, suggest improvements, and rate quality, write those steps as an output style (a reusable markdown instruction file). The metadata names the style and keeps the coding instructions, a setting that matters only on the full system prompt.

```markdown
---
name: Code Reviewer
description: Thorough code review assistant
keep-coding-instructions: true
---

You are an expert code reviewer.

For every code submission:
1. Check for bugs and security issues
2. Evaluate performance
3. Suggest improvements
4. Rate code quality (1-10)
```

Every project can use it once it is saved as `~/.claude/output-styles/code-reviewer.md`.